At case 180 of 200, the test script for a real-estate listing writer crashed. It had been holding every graded result in a list, planning to save the file at the end, so all 179 finished listings and their scores were gone.

An eval runner for a Claude app, meaning the script that runs test cases and grades the outputs, should write each result row as its case completes. In the default layout the rows go to `results.jsonl`, which holds one JSON object per case. As soon as a listing is generated and graded, its row goes to disk.

A single batch write at the end ties every finished case to the survival of the whole run. With row-by-row writing, a crash midway leaves the completed cases saved.